**Porting checklist: structured outputs on Amazon Bedrock**

An application that uses structured outputs (JSON outputs through `output_config.format`, or tools with `strict: true`) on Claude Opus 5.6 or Claude Sonnet 5.6 sees schema failures differently after a move from the Claude API to Amazon Bedrock. A schema failure here means that the output never matched the schema.

1. **Find the existing handler.** On the Claude API, the failure is an HTTP 200 whose `stop_reason` is `"schema_enforcement_failed"`. It is billed, a batch lists it as `succeeded`, and the SDKs don't retry it or raise an API error.
2. **Add the error path.** Bedrock reports the same failure as a 400, or as an `error` event when the response is streamed. The request was valid despite that status. Drop the output and route the case to the handler from step 1.
3. **Cover message threads.** On a message thread, a stream that has already sent part of the tool call also ends with that `error` event, and it gets the same treatment.
4. **Keep the recovery rule.** A repeat of the request can succeed, and on a message thread the repeat is sent as a new thread. Server tools can run again when it is repeated. After a second failure, check whether the prompt and the schema request the same keys and values.
5. **Confirm when tools execute.** Run tool calls only if `stop_reason` is `tool_use`, and on a stream wait for `message_stop` first. The final message from a stream helper can end in a `tool_use` block with incomplete input. The code should also accept that a successful response can hold fewer calls than Claude made.